**Design note: what a Claude API cost audit gathers before proposing changes**

A cost audit relies on three kinds of input: prices and published measurements, token counts, and the rules on which request edits are valid. Each has its own origin.

*Prices and measurements.* Rates and multipliers for each model are read from Anthropic's live Pricing page. Current measured expectations, along with the advice on which model to start with, are read from the Cost Optimization page. The two are fetched together at the outset, ahead of any sizing, and the report records which pages were fetched and when. Where a fetched page is unavailable, the report says so and does not quietly substitute a remembered value.

*Token counts.* Prompts and files are measured with the Claude API's `count_tokens`. It returns a count while performing no inference, so sizing the input side does not require generating a response.

*Edit rules.* A third page is fetched conditionally. The trigger is any cost lever on the shortlist that alters conversation history, changes `system`, changes `tools`, or moves the workload to another model. For such a lever, the Preserved thinking page is consulted before its diff is proposed. That page answers two questions that vary by model: whether the model runs the preserved thinking check, and what happens on that model when the check fails. The client-side pruning recipes in Anthropic's cost guide and cookbook do not take this check into account, so the Preserved thinking page decides which history edits are acceptable.